# Four mistaken beliefs about paying for tools on the Claude API

Tool use lets Claude call functions, either ones your application runs (client tools) or ones Anthropic runs (server tools). These misunderstandings lead to wrong cost forecasts.

**"Tool definitions are configuration, so they cost nothing."** Pricing starts from the total number of input tokens sent to the model, and the `tools` parameter is included in that total. Tool names, descriptions and schemas all count. An inventory tool with a long description and a large schema adds more tokens than a brief one.

**"Only Claude's prose is billed after the first request."** The blocks that carry the exchange are tokens too. A `tool_use` block, which holds Claude's structured call, adds tokens in responses and in requests. A `tool_result` block, which holds what your code sends back, adds tokens in requests.

**"Every tool call has a per-call fee."** The price has three components: input tokens, output tokens generated, and additional usage-based pricing. The third applies to server-side tools only. A function that your application runs involves the first two.

**"Server tools all share one surcharge."** Some server tools add usage-based charges on top of tokens, and the rates are set per tool. Web search charges for each search performed. The code execution tool, which runs Python and Bash code in a sandboxed container, has its own rates. A research agent that both searches the web and executes code needs each tool's pricing looked up individually, with both added to the token cost.